**Q: I always thought a refusal midway meant throwing the output away. Is there any signal that the partial text can be kept?**

There is, when you use fallback credit, the Messages API beta enabled by `fallback-credit-2026-07-01`. Look at `fallback_has_prefill_claim` in the refusal's `stop_details`. A value of `true` means the retry on another Claude model can continue the partial response.

To do that, append the refused `content` as one assistant message at the end of the conversation and send the retry with the token. Drop tool calls that have no result and trim trailing whitespace first. The fallback model resumes from that point, and server tools that already ran are not run again. If server tools have run and the flag is `true`, the token works only when you continue the response.